**Q: Can any organization with Claude API access manage Claude in Slack programmatically? I assumed it was generally available.**

No on both counts. The interface for this is the Claude Tag API, which changes and audits the settings of Claude Tag (Claude working as a teammate in Slack) for channels and workspaces. It is still in beta, and only Claude Enterprise organizations can use it.

If your organization is not a Claude Enterprise organization, the API is not available to you. If it is, remember the beta status when you write your integration: requests carry the beta header value `experimental-claude-tag-2026-10-21`, which the SDK and the `ant` CLI add for you.